An accountant reviewing a client's business summary wants to know what period it covers, where the numbers came from and whether anything was missing when it was written.

The Appendix at the end of the Business Pulse report records this. The output template of the business-pulse skill in Anthropic's Small Business plugin gives it four fields:

- **Window**: the date range.
- **Sources pulled**: the connectors, or linked tools, that returned data.
- **Sources unavailable**: a list with a reason for each, such as "Gmail — auth error" or "Zoho Desk — not connected".
- **Thresholds used**: a note of any TODO thresholds that are still defaults.

From these fields the accountant can tell a tool that failed from one that was never connected, and can see which thresholds have not yet been changed from their default values.